**Claude Fable 5.2 has the higher input price, so its cached reads must cost more than Claude Opus 4.8's, no?**

They cost less, because the prompt cache read rate depends on the model. Claude Opus 4.8 charges the standard 10% of base input price, which is $0.50 per million tokens on its $5 input price. Claude Fable 5.2 charges 2.5%, so its $8 input price yields $0.20 per million tokens read from cache. The 2.5% rate also covers Claude Fable 5.1, Claude Mythos 5.2 and Claude Mythos 5.1. A middle tier of 5% applies to Claude Opus 5.6, Claude Opus 5.5, Claude Sonnet 5.6 and Claude Sonnet 5.5. When you compare models, multiply each one's base input price by its own rate.